Prompt caching reads on Claude Platform are priced as a percentage of each model's base input price, and the percentage varies by model. It is 2.5% on Claude Fable 5.2, Claude Mythos 5.2, Claude Fable 5.1, and Claude Mythos 5.1. It is 5% on Claude Opus 5.6, Claude Opus 5.5, Claude Sonnet 5.6, and Claude Sonnet 5.5. Other models, including Claude Opus 5, charge 10%.